**Mixed `content` in a Claude API `tool_use` response**

The `content` array of a response whose `stop_reason` is `tool_use` is not limited to tool calls; a `text` block may appear there too. In this `claude-opus-5-6` example, a sentence precedes the call:

```json
"content": [
  { "type": "text", "text": "I'll check the current weather in San Francisco for you." },
  {
    "type": "tool_use",
    "id": "toolu_01A09q90qw90lq917835lq9",
    "name": "get_weather",
    "input": { "location": "San Francisco, CA", "unit": "celsius" }
  }
]
```

The follow-up request keeps the earlier messages and appends this whole array, unmodified, as an `assistant` message.